Confirmation bias, easy tasks and delayed testing can each keep a scientist from facing the assumptions that put a project at risk. The countermeasures are to try to convince oneself that one is wrong, to set aside everything except the key risk points, and to design go/no-go experiments (tests whose result means go, pivot or stop) as soon as they are feasible. Anthropic's bio-research plugin teaches these as the first three key principles of Risk Assessment and Assumption Analysis, Skill 2 of its scientific-problem-selection skill, with the third titled "Early and Often."